**Q: The admin page has one "Mobile app restriction" setting. Which Compliance API field matches it?**

Two fields do. When you call the Claude Compliance API's `GET /v1/compliance/organizations/{organization_id}/settings`, that one admin setting is reflected in a pair of booleans. `public_mobile_apps_enabled` tells you whether the organization allows Claude's mobile apps, such as Claude for iOS and Claude for Android; its value does not apply to Claude for Intune. `managed_mobile_apps_enabled` tells you whether the organization allows Claude for Intune.

Be careful with the second one: a value of true means Claude for Intune is permitted, and it does not mean that the app has been set up. Check both entries to get the whole picture of mobile access.